Handing the server API key to every engineer and application leaves the callers of a self-hosted Claude Managed Agents deployment unseparated, so that key belongs with administrators. Everyone else comes in through single sign-on, with their groups mapped to `developer` or `user`. A deployment dedicated to a particular trust level adds a stricter rule, since a role lets its holder run sessions in all of the deployment's environments. Grant roles there just to the callers permitted at that level, and leave out the `default_role` setting.